**`disableConfigDeprecationWarnings` and the older-servers warning**

`disableConfigDeprecationWarnings`, set to `true`, hid a warning that Claude Desktop v19.39161.1 (2026-12-17) introduced, though only until the warning's last day. The warning was set to show from December 21, 2026, on third-party (3P) deployments where `coworkEgressAllowedHosts` lists hosts and the Admin Console isn't used. It said that commands in chats and tasks may stop connecting to older servers. The message appeared even in deployments whose servers were new.